Pacing against a budget requires that the model can see it, and on Claude Platform that is what a task budget provides on supported models. A developer adopting the feature in the Claude API should confirm four things first: model support, the beta header, what the budget counts, and the behavior after the budget is exhausted. The page `https://platform.claude.com/docs/en/build-with-claude/task-budgets.md` describes each one.